**Two services, one pipeline: from a recording to interview questions**

The Claude Cookbook includes a Python notebook titled "Transcribe an audio file with Deepgram & use Anthropic to prepare interview questions!", published on April 10, 2024. It turns a prerecorded audio file into a list of suggested interview questions, and it does so in two stages handled by two different companies.

Stage one is speech-to-text, the conversion of spoken audio into written words. Deepgram, a third-party service, performs it and returns a transcript. Stage two is analysis: the transcript is passed to Claude, which proposes questions an interviewer could ask on the basis of what was said. The audio goes only to Deepgram. Anthropic receives the text that Deepgram produced.

Because the first stage runs on Deepgram, the notebook needs a Deepgram account and a personal Deepgram API key. It also needs the address of an audio file hosted on a server. Two variables hold these inputs:

```python
# Deepgram API key
DG_KEY = "your Deepgram API key"
# URL of the audio file
AUDIO_FILE_URL = "https://static.deepgram.com/examples/nasa-spacewalk-interview.wav"
```

The URL shown is the default value, a sample recording provided by Deepgram, so a reader with no audio of their own can still run every step. Any other audio file can take its place, provided it can be reached by URL.

Someone preparing a follow-up conversation with a podcast guest, for instance, would put the address of a hosted episode in `AUDIO_FILE_URL`, let Deepgram transcribe it, and receive questions from Claude that build on the transcript of that episode.